**I want to build my own agent. Why look at Claude Code or Computer Use first?**

*Experienced backend dev here. I don't need a coding assistant or desktop automation, I need to design an agent. Are those two relevant to me at all?*

They are, as case studies. Anthropic built both applications: Claude Code is an agentic coding assistant that runs in the terminal, and Computer Use is a set of tools that lets Claude interact with a desktop environment. Each is a useful tool in its own right, and each is also a real-world example of an AI agent in action. Examining how they work shows what makes them successful as agents, and that understanding gives you a solid foundation for your own agent development.